**What's the exact setting for choosing between a 400 and a dropped thinking block? I keep guessing at the key.**

The documented name is `block_binding.prefix_mismatch_behavior`, and `block_binding` sits inside the `thinking` object of a Claude API request. The full path is:

```
thinking.block_binding.prefix_mismatch_behavior
```

It controls what happens on a prefix mismatch, meaning the conversation before a replayed thinking block has changed. The value `"error"` rejects the request, and `"drop_block"` drops the failing thinking so the request succeeds. Send it with the `thinking-binding-controls-2026-08-01` beta. No other key under `block_binding` is the documented name for this setting, so production code should spell it exactly this way.